When an analysis is large, a plan comes from Claude in draft form, and Claude checks with the user before it reaches any new resources. The work is then submitted as a job to the lab's existing compute. Anthropic described this workflow for Claude Science, its workbench for scientists, in the beta announcement dated June 30, 2026.